**Guarding MCP servers against tampered state**

A malicious or compromised MCP client could edit the context that a server asked it to carry between two requests. The 2026-07-28 specification therefore requires servers to regard that value as controlled by an attacker. Where the value affects who is authorized, which resources are reached or how business logic runs, a mechanism such as HMAC or AEAD is mandatory, and state that does not verify must be refused. The single exception covers cases where the worst outcome of tampering is request failure. The value concerned is the `requestState` field of the Multi Round-Trip Requests (MRTR) pattern.